**Q: Agent loop on Claude. When should it stop?**

An effective Claude agent keeps executing its tools until one of three things happens:

1. It reaches an iteration limit.
2. It encounters an error.
3. It meets its success criteria, the conditions that define the task as done.

Until one of those occurs, the agent continues calling tools. Iterating in this way allows course correction and refinement, because the result of each call can inform the next one. The loop works best when paired with a small number of simple, well-defined tools, an approach the Claude Academy course "Claude with Amazon Bedrock" draws from Claude Code and Computer Use.